**Q: My routine for a freshly published Claude Code plugin is to update the marketplace by hand and only then install. Do I still need that first step?**

You can drop it on current versions. Claude Code 2.1.232 (August 13, 2026) changed the install command so that it refreshes the marketplace before installing:

```
/plugin install plugin@marketplace
```

Here `plugin` stands for the plugin's name and `marketplace` for the marketplace that lists it. Because the refresh comes first, a newly published plugin installs without a manual marketplace update. If you are unsure whether your installation includes the change, `claude --version` prints the version number.